The merged config chain is what the Claude Office add-in substitutes against when it expands a `{{key}}` template in an `mcp_servers` entry. It has three layers: manifest params, then extension attrs, then the bootstrap response, and each layer overrides the one before. As a result, `{{gateway_token}}` resolves when `gateway_token` is in the manifest, in an attr or elsewhere in the response. The bootstrap endpoint does not need to echo a value back just so a template can see it.